**Can Claude operate a real iPhone from Claude Code Desktop?**

It can't. A developer who wants Claude to tap through an app on an actual iPhone or iPad will find that physical hardware is outside what Claude controls. The devices that Claude builds to, launches on and checks are simulated ones. That work happens in the iOS Simulator pane of Claude Code Desktop, which is in public beta on macOS and streams a simulated device's screen live next to the chat.